Out of habit from other gateways, a game studio's tools programmer wrote his routing rules as a YAML list, one dashed entry per server. He also wonders whether short names or full hostnames are tried first.

For MCP tunnels on Claude Platform (research preview), the proxy's `routes` field is a flat string map (`map[string]string`), not a list. Each key is a subdomain or a full hostname, and each value is an upstream URL:

```yaml
routes:
  assets: http://10.0.1.4:8080
  builds: http://10.0.1.5:9000
```

Lookup happens in two steps. The proxy first tries an exact match on the incoming hostname. After that, it strips the `tunnel_domain` suffix (the base domain assigned to the tunnel) and matches the remaining subdomain. Bare keys like `assets` and `builds` therefore require `tunnel_domain` to be set, while a full-hostname key is found in the first step.